Yuki recently moved abroad to teach music and is setting up Claude for lesson planning. She still has her old phone number alongside a new local one and wonders whether it matters which she uses.

It does matter. Creating a Claude account requires a phone number from one of Anthropic's supported locations, so the number she provides has to come from such a location. The phone number is only one condition: both the free version of Claude and paid plans such as Pro are limited to people physically located in a supported location, so where Yuki is living counts too. If both conditions are met, she goes to claude.ai and starts with "Continue with email" or, if applicable, "Continue with Google".